**Five mistaken assumptions about Enterprise Frontier Safeguards on Claude Platform on AWS**

Enterprise Frontier Safeguards (EFS) is a beta feature that uses your own Amazon S3 bucket and, optionally, your own AWS KMS key, called a customer-managed key.

**"New objects in the bucket prove my workspace is using it."** That doesn't hold for a shared bucket. Where another workspace already sends data to the bucket chosen under **Sealed Safety Data storage**, new objects don't show that your selection took effect. Ask your Anthropic account team before sending real traffic.

**"I should look in CloudTrail in my bucket's region."** The place to look is **Event history** in `us-east-2`, even for a bucket located elsewhere. There, every `AssumeRole` call into the IAM roles from your setup should come from the Anthropic account in your setup file. Setup files from the Claude Console name `804820989669`.

**"Each request should leave a call on my key."** Once the key takes effect, AWS CloudTrail does show `Encrypt` or `Decrypt` calls, but they don't match requests one to one. The detail to check is the caller: for any call from outside your team, `userIdentity.invokedBy` should read `aws-external-anthropic.amazonaws.com`, the service principal allowed in your key policy.

**"Allowing `DeregisterAccountExternalStorage` lets someone erase the bucket."** This `aws-external-anthropic` action covers deleting a storage destination. Doing so doesn't delete the S3 bucket.

**"The platform's own actions are enough to attach a key."** Beyond the `aws-external-anthropic` and AWS STS actions, the IAM principal needs the KMS permissions for that particular key. Attaching a key is permanent.